A developer at a furniture retailer runs a Claude Enterprise MCP tunnel and wants Claude to reach a new warehouse-stock MCP server. The server answers on `https://` with a certificate from the company's private certificate authority (CA), and she is unsure which setting makes the tunnel's proxy trust it.

The Configuration reference page for MCP tunnels in Claude Enterprise fits this question, because it documents proxy settings and chart values. If that CA was added to the proxy's image, she sets `upstream.tls.include_system_cas` to `true`. For any other private CA, she sets `upstream.tls.ca_file` to a bundle holding it, mounted in the proxy's container as the proxy settings show.

The change goes under `gateway.config` in her chart values, or in `config/mcp-proxy.yaml` on Docker Compose. All routes share these settings, so she keeps what her other servers need, including any CA already in the bundle.